**Q: Some of our Claude for Excel spans have no cache token fields. I assume that means the add-in turned caching off for those calls?**

No. The Claude for M365 add-in (Excel, PowerPoint, Word, and Outlook) requests prompt caching on every call. The cache attributes on `agent.stream`, the span for each model API call of the main conversation, are set from the provider's response. `cache_read_tokens` counts tokens served from the prompt cache, and `cache_creation_tokens` counts tokens written to it. When the provider does not return those numbers, the add-in omits the attributes, so your queries should allow for their absence.

This applies to the custom OpenTelemetry collector, available to Claude Enterprise organizations and to direct-provider deployments on Amazon Bedrock, Google Cloud Vertex AI, Microsoft Foundry, or an LLM gateway.